**Pairing tool calls with their outputs in exported chats**

*Some Claude Enterprise chats in the unified Claude experience carry on in a cloud session. Do I stitch two records together, and how do I link each output to its call?*

No stitching is needed: the Compliance API returns a chat that continues in a session in the cloud as one chat.

Claude's work there sits in each message's `content`. A `tool_use` block gives the tool's `name` and `input`, and a `tool_result` block gives the output. Match the result to its call through `tool_use_id`.

Plan for two more points. A `tool_result` block can also hold connector text kept in a file. There are also documented exceptions that chat messages do not return, so review those before treating the export as complete.